Marcus volunteers on the web app that his community orchestra uses for rehearsals. The conductor sometimes broadcasts a session to an outside audience, and Marcus wants a label on screen that updates when the broadcast's state changes. The app uses the Zoom Video SDK for Web, where the matching event is `live-stream-status`. It fires when the live stream status changes and hands the handler a `LiveStreamStatus` value.

```typescript
client.on('live-stream-status', (status: LiveStreamStatus) => {});
```

The handler's argument is the status itself, with no wrapping object, so Marcus can use `status` directly to refresh his label. In the events reference of the Zoom plugin, a partner-built Claude plugin in Anthropic's knowledge-work-plugins repository, this is the one event listed under Live Stream Events.